`advisor`, a member of the `multiagent` block in Claude Managed Agents (beta), names the model that a session's primary thread can consult mid-turn. On an agent of type `multiagent_20261001`, this member survives any update that does not mention it. Leaving the key out therefore changes nothing about the advisor. Removal needs the explicit value `{"type": "disabled"}`, sent as `multiagent: {"type": "multiagent_20261001", "advisor": {"type": "disabled"}}` to an agent that already has that type.